A pasted bibliography can contain entries that don't exist, entries that don't match, and works that were retracted. Claude can flag all three problems by comparing the citations with the OpenAlex index of scholarly research. The skill intended for this job, when a user supplies a reference list or citations, is check-references, part of the OpenAlex plugin in the Claude marketplace.